**Sign-in for our local Microsoft 365 connector in Claude Desktop on 3P suddenly opened a browser, and now tool calls fail with `AADSTS53003`. What happened?**

The connector most likely fell back from the OS identity broker to the browser. With `microsoftAuthBroker` at `auto`, a brokered attempt that fails with an error the broker cannot recover from sends the connector to the system browser. It stays on the browser flow until Claude Desktop restarts.

On tenants that require a compliant device, tool calls then fail with `AADSTS53003`, unless the browser itself carries the device identity. First fix the broker requirement that caused the fallback, then restart the app. The restart matters because the connector won't leave the browser flow while the app keeps running.